One part of a Claude API agent's request is static and another part grows with every turn, and the caching setup for multi-turn agents treats them separately. The static part, the system prefix, receives exactly one breakpoint placed by the developer. The growing part, the tail of the conversation, is left to caching enabled at the top level, provided that automatic caching is available. The recommended placement is this pairing of an explicit breakpoint with top-level automatic caching.